A sales rep at a wine importer pushes a fix to the Git repository behind her own plugin, then finds she still has the previous version. The internal status tool, built on the Plugins API, insists she is on the new one because it picks the newest entry.

The tool's assumption is outdated. A change announced on January 7, 2027 let Git-synced updates to member-owned plugins wait for their content scan while the member keeps the version they have. During that wait, the newest version is not the served version.

Two kinds of Plugins API code need updating: code that treats the newest version as served, as this tool does, and code that looks for failed updates in the plugin's scan result. The change reaches organizations gradually, so a tool that still looks correct in another organization may need the same update.